A host can arrive in a Zoom meeting to find that a participant has already turned off an AI Companion feature. The Zoom Meeting SDK for Windows lets the host restore the features with `TurnOnAgain()` or accept that they stay off with `AgreeTurnOff()`. The Zoom plugin's example in Anthropic's knowledge-work-plugins repository also reads `GetFeatureList()` and `GetAssetsDeletedFeatureList()`, each returning an `IList<AICompanionFeature>*`. All four methods belong to `IAICompanionFeatureTurnOnAgainHandler`, which reaches the app through the callback `onAICompanionFeatureTurnOffByParticipant`:

```cpp
void onAICompanionFeatureTurnOffByParticipant(
    IAICompanionFeatureTurnOnAgainHandler* handler) override
```